Every login to a new dog-walking app fails at the signature check. The developer reused verification code from an older project, and that code allows RS256 signatures only.

Signing in with Claude (a Beta Service) signs an app's ID tokens, the JWTs that identify the person, with ES256 by default. They use RS256 only after the app is switched to RS256 in the Claude Console. The developer can either change the verifier to accept ES256 or make that switch.

Allowing both algorithms permanently is the wrong fix. The discovery document at `https://identity.anthropic.com/users/.well-known/openid-configuration` lists `ES256` and `RS256` under `id_token_signing_alg_values_supported`, but an app should accept only the algorithm that it is set to. The one exception is the period during a switch.